**Handling a 403 when listing tunnel certificates**

An HTTP 403 may come back from the deprecated Admin API beta route that lists an MCP tunnel's certificates, `GET /v1/organizations/tunnels/{tunnel_id}/certificates`, which `/v1/tunnels` on the Claude API supersedes. Error handling should allow for the general HTTP errors that every method can produce and also inspect `error.details.error_code` in the response body. The code specific to List Tunnel Certificates that pairs with status 403 there is `sandbox_egress_restricted`.